**Agent Skills discovery: local versus hosted agents**

Discovery in Agent Skills is the step in which an agent finds the skills available to it, and the method depends on where the agent runs. A locally-running agent can scan the user's filesystem for skill directories. A cloud-hosted or sandboxed agent needs an alternative discovery mechanism instead. The options include an API, a remote registry, or assets bundled with the agent.